**Tile request to the transparency log returned 404. Retry the same URL until it works?**

Work out the cause first. On the tile endpoints of the Access Transparency transparency log (beta, Compliance API), one cause is a tile position beyond the current tree size. Another is a request for a partial tile, marked by `.p/{width}`, that has filled since: the partial form can return `404` even though the full tile exists.

For the second cause, request the full tile instead of repeating the partial URL. That fallback is the client's job under the C2SP tlog-tiles specification, and standard clients already perform it. Separately, every transparency log endpoint returns `404` until your log is created, which happens when your first Access Transparency event is recorded after enablement.